Three months after deploying Claude Code's example HIPAA settings, a tools administrator named Gideon has two requests in his queue: let sandboxed commands reach another host, and approve a plugin a team wants. He asks whether the original file still contains whatever he approves.

The Claude Code HIPAA settings example README, in the anthropics/claude-code repository, warns that its files don't cover anything an organization later allows. A sandboxed command can send data to any allowlisted host, meaning any host in `sandbox.network.allowedDomains`, and that includes other repositories on the same Git host. An approved plugin, MCP server, or hook runs outside the sandbox altogether. Gideon therefore weighs each request on its own: the new host becomes a place data can go, and the plugin would run without the sandbox around it.